**Three values of `display` in the Claude API `thinking` parameter**

`display` sits inside `thinking` and decides what thinking text comes back.

* `"omitted"`: blocks carry a signature and no text. Many models use this by default.
* `"summarized"`: the value to set when the thinking field is empty.
* `"titles"`: requests thinking titles, which are in beta. Only streaming requests receive them, and not every block has one.

The relevant part of a request that asks for summaries:

```json
{ "thinking": { "display": "summarized" } }
```